**Q: My understanding is that the Claude for commerce plugin is only for greenfield builds. We already have a store assistant in production, so it's no use to us, correct?**

Incorrect: one of the plugin's four Claude Code commands is designed for an agent you already run.

```text
/review-commerce-agent
```

First it maps your existing agent. Next it compares that agent with the reference implementation in Claude for commerce, the open-source blueprint for shopping and merchant agents. Finally it converts the parts you pick, so the choice of what moves to the reference design is yours.

The plugin uses the cloned repository at github.com/anthropics/commerce-agents as its reference, and the README there has the installation steps.